Mei has joined a team whose desktop AI assistant talks to a calendar service. While reading the logs she cannot tell which component opens the connection or what format the messages use, and teammates use the word "client" loosely.

Her team uses the Model Context Protocol (MCP), which names three roles. A **host** is the LLM application that initiates connections, which here is the desktop assistant. A **client** is a connector that lives within the host application. A **server** is a service that provides context and capabilities, which here is the calendar integration. Communication between them is established with JSON-RPC 2.0 messages, so that is the format Mei is looking at in her logs. The distinction to remember is that the client is a part inside the host, not the whole application.